Some orders in a florist's delivery planner freeze for good. Logs show the pattern: the agent asked to check van availability, the connection blinked, the app reconnected, and then both sides waited.

In Claude Managed Agents, certain tool calls stay pending until the client resolves them. A custom tool's call is answered with `user.custom_tool_result`. A call whose `evaluated_permission` is `ask` is answered with `user.tool_confirmation`. If the event stream drops while an `agent.tool_use`, `agent.mcp_tool_use` or `agent.custom_tool_use` is waiting on such an answer, the session idles. The stream has no replay, so a client that merely reconnects never resolves the call, and the session deadlocks.

On every connect or reconnect, open `GET /v1/sessions/{id}/events/stream`, fetch `GET /v1/sessions/{id}/events`, and dedupe by event ID. The planner then finds the unanswered van check and sends its `user.custom_tool_result`.